On a secondhand furniture marketplace, a developer wants Claude to pull attributes out of sellers' listings. To stay flexible, his draft TypeScript type has a single open-ended `attributes` lookup that accepts any name paired with any text.

That design doesn't suit structured outputs, the Claude API feature that makes responses follow a schema. A map, dictionary, or record type lists no keys for Claude to fill. Each object in the schema should name every one of its keys, so he spells out the attributes that the listing page shows. With the TypeScript SDK's Zod helper, the schema becomes:

```typescript
import { z } from "zod";
import { zodOutputFormat } from "@anthropic-ai/sdk/helpers/zod";

const ListingSchema = z.object({
  material: z.string(),
  color: z.string(),
  needs_assembly: z.boolean()
});

const format = zodOutputFormat(ListingSchema);
```

He passes it to `client.messages.parse()` as `output_config: { format }`. Claude now has three named keys to fill: `material`, `color`, and `needs_assembly`.